An internal tools developer, Leila, maintains a data-cleanup skill and has to decide which audience to write her next guide for. She does not know whether colleagues reach for it in chat, in their terminals, or elsewhere.

The Claude API's Get Skill Usage endpoint (`GET /v1/organizations/analytics/skills`) breaks this out per product. It needs a Claude Enterprise plan and an API key with the `read:analytics` scope. Three fields to compare are:

- `chat_metrics.distinct_conversation_skill_used_count`: distinct claude.ai conversations in which the skill was used.
- `claude_code_metrics.distinct_session_skill_used_count`: distinct Claude Code sessions.
- `cowork_metrics.distinct_session_skill_used_count`: distinct Cowork sessions.

When Leila queries a range with `starting_date` and `ending_date`, these counts are approximate, with a typical error under 2%. They are null on aggregated rows where a distinct count cannot be computed, so her script should keep null separate from zero.